**How a travel server gets final approval over MCP**

A user has chosen a Barcelona vacation package: flights June 15-22 and a beachfront hotel for $3,000 in total. Before proceeding, the travel booking server needs the user's approval and any missing details. It can show that summary along with fields for seat, room type, and travel insurance choices, then ask for emergency contact information, hotel requests, or traveler details as the reservation moves forward. The Model Context Protocol (MCP) feature behind these structured requests to the user is elicitation, as defined in protocol version `2026-07-28`.